Listing Zoom Contact Center skills uses a different OAuth scope from fetching one skill, according to the Zoom plugin's granular scopes reference in Anthropic's knowledge-work-plugins repository. Three scopes cover the list endpoints for skills, skill categories and the users of a skill:

```
contact_center:read:list_skills:admin
contact_center:read:list_skill_categories:admin
contact_center:read:list_skill_users:admin
```

Getting, creating, updating or deleting a single item instead uses read, write, update or delete admin scopes, such as `contact_center:read:skill:admin`, on the resources `skill` and `skill_category`.